An engineer on a dog-training app keeps a counter variable whose only job is numbering repeated Claude test attempts, and it starts at 1. The attempts are already stored in the order they ran.

That counter can go. The hillclimb state schema v2 describes `state.json`, the handoff from an adapter to the renderer behind `report.html`, and stores each attempt as a `RepResult` inside an array. Its `rep` field is optional. When the adapter omits it, the number defaults to the entry's index in the `RepResult[]` array, and arrays preserve order. The two entries below are therefore reps 0 and 1:

```json
"v1": [
  { "scores": { "correct": 1 } },
  { "scores": { "correct": 0 } }
]
```

If the engineer does write `rep` explicitly, numbering is 0-based, so the first attempt is `0`.